A developer runs a recipe-suggestion service in Node.js. To see what happens during each Claude call, she has scattered `console.time` statements around the code, and she wants structured records that a tracing tool can read.

The Anthropic TypeScript SDK works with OpenTelemetry, a standard in which each operation is recorded as a span. Spans come from a tracer provider, and the application registers one globally with `trace.setGlobalTracerProvider`. Order matters: registration has to happen before the first SDK call that should be traced. After that, a plain `new Anthropic()` client produces spans with no extra options.

```typescript
import Anthropic from "@anthropic-ai/sdk";
import { trace } from "@opentelemetry/api";
import {
  ConsoleSpanExporter,
  SimpleSpanProcessor,
  TracerProvider,
} from "@opentelemetry/sdk-trace";

const provider = new TracerProvider({
  spanProcessors: [new SimpleSpanProcessor({ exporter: new ConsoleSpanExporter() })],
});
trace.setGlobalTracerProvider(provider);

const client = new Anthropic();
const message = await client.messages.create({
  model: "claude-opus-5-6",
  max_tokens: 1024,
  messages: [{ role: "user", content: "Suggest a lentil dish" }],
});
```